**Q: I've got a `CLAUDE.md` a few folders up in my project. Am I right that `merchant_agent_sdk` keeps it out of the merchant agent's context?**

Yes. In Anthropic's commerce-agents repository, `make_options` in `merchant_agent_sdk` stops the Claude Code CLI, which the Claude Agent SDK starts, from loading any `CLAUDE.md` above the working directory. The function also protects what users type: it sets `verbatim_prompts` and turns file mentions off, so the CLI sends user text to the model unchanged. The package's README lists these two behaviors as "No stray context" and "Messages go as written."